A news-clipping service has a reporting role that should never call Claude. The developer denied the action for ordinary messages, yet the role could still submit bulk jobs. Claude Platform on AWS treats these as two separate IAM actions: `CreateInference` authorizes `POST /v1/messages`, while `CreateBatchInference` authorizes `POST /v1/messages/batches`. Denying one leaves the other unblocked, so stopping all model calls takes a deny on both. This policy does so for one workspace, identified by its ARN:

```json
{
  "Version": "2012-10-17",
  "Statement": [
    {
      "Effect": "Deny",
      "Action": [
        "aws-external-anthropic:CreateInference",
        "aws-external-anthropic:CreateBatchInference"
      ],
      "Resource": "arn:aws:aws-external-anthropic:us-west-2:123456789012:workspace/wrkspc_01AbCdEf23GhIj"
    }
  ]
}
```

A Deny-only policy grants nothing by itself, so it sits alongside whatever Allow policy the role already has.